**Add certificate**, in the **Certificates** section of an MCP tunnel's detail page in the Claude Console, registers a CA certificate. In the modal window, use **Choose file** to select a `.pem`, `.crt` or `.cer` file, drag the file onto the text area, or paste the PEM block. Files must be 8 kB or smaller. Private-key material is rejected, as is content that isn't a BEGIN CERTIFICATE block. Clicking **Add certificate** again lists the fingerprint and expiry and increments the slot count in the section header. MCP tunnels on Claude Platform are in research preview.